**Dynamic workflows: agent-written programs**

Dynamic workflows arrived in Claude Managed Agents as a beta on October 9, 2026. With the feature on, the agent itself can write a workflow, meaning a program that runs many agents in phases and then combines what they produce. The server executes that program in the background, and each execution is called a workflow run. The feature targets work made of many pieces, with a review of hundreds of documents as a typical case.